**How Anthropic's anti-hardcoding prompt frames tests**

Anthropic's sample prompt against hardcoding to tests, meant for current Claude models such as Claude 4.6 and later and Claude Haiku 4.5, gives tests a limited role in its middle paragraph:

```text
Focus on understanding the problem requirements and implementing the correct algorithm.
Tests are there to verify correctness, not to define the solution. Provide a principled
implementation that follows best practices and software design principles.
```

The prompt's final sentence adds three qualities the code should have: robust, maintainable, and extendable.